**I strip trailing whitespace and keep just origin, size and root hash before checking the signature. Why does verification fail?**

You have changed the signed bytes. For an Access Transparency transparency log checkpoint (beta, Compliance API), the signature covers the note body, meaning every byte before the blank line, and that includes the newline that ends the body. Trimming it breaks the match. Rebuilding the body from three fields is also unsafe, since a checkpoint can carry more lines after the root hash and the signature covers those too. Verify against the raw bytes exactly as received. When you interpret the content, ignore any extra lines that you do not understand.